The `triage-nda` skill, in the Legal plugin of Anthropic's knowledge-work-plugins repository, adds handoff instructions for non-disclosure agreements classified YELLOW (counsel review) or RED (full legal review). Claude is told to identify the specific person or role that should review, if the organization has defined routing rules. It is also told to include a brief summary of issues so that the reviewer quickly understands the key points. For RED NDAs, the skill has Claude recommend sending the organization's standard form NDA as a counterproposal, provided the organization has one.